**In a deployment's Markdown file, is the text under the frontmatter just notes for humans?**

No, `ant apply` (`ant` CLI 1.30.0 or later) uses it. A Claude API deployment is a Markdown file in `deployments/`: the frontmatter is the request body, and the prose becomes the message that starts each session.

```markdown
---
name: Nightly review
agent: ../agents/reviewer.md
environment_id: ../environments/cloud.yaml
resources:
  - path: ../memory_stores/review-notes.yaml
    access: read_write
schedule:
  type: cron
  expression: "0 3 * * *"
  timezone: America/Los_Angeles
---

Review any open pull requests. Start with the oldest.
```

Every session from this deployment opens with that last line. The paths are resolved as well: `agent` is sent as `{type: agent, id, version}`, and `environment_id` is sent as the environment's ID.